**Worked example: tracing the effects of accepting the Enterprise Frontier Safeguards terms**

A company uses Claude Platform on AWS through a Claude Console organization called Research. Research has a parent organization, which also holds a sibling organization called Sales. A further eligible organization, Labs, is linked to the same Verification Portal (portal.anthropic.com) profile as Research, while the parent and Sales are not linked to it. The company accepts the terms for Enterprise Frontier Safeguards (EFS), which is in beta, for Research.

**Which organizations get the Compliance API?** Research gets it and activity recording starts. Labs gets it too, because it is eligible and shares the portal profile. If the company links another organization to that profile next month, that one can also receive it. The parent and Sales don't inherit it from Research, since the Compliance API doesn't travel through the parent relationship.

**Can Research switch the Compliance API off?** It can't do so itself, because it has EFS.

**What new control appears?** An Organization Admin can now turn off Anthropic Human Review.

**When does Access Transparency start?** This record of Anthropic personnel access starts per workspace. On Claude Platform on AWS, it begins when the admin turns on EFS for a workspace or attaches a customer-managed key to one. On Claude Platform or Claude Models on Google Cloud (Anthropic managed), turning off Human Review for a workspace would also start it.

**What about stored traffic?** Research's workspaces that retain data, in Anthropic-managed storage or the company's bucket, may now keep request and response copies, and these survive later reconfiguration. Staff can read one only with **Safety Case and Transcript storage** connected or after Anthropic flags it for review.